Five minutes or one hour: since May 22, 2025, developers using prompt caching on the Anthropic API have been able to pick either time to live (TTL). The 5-minute TTL is the standard. The 1-hour TTL is opt-in, carries an additional cost and is what Anthropic called "a 12x improvement." This longer option is known as extended prompt caching.